**`api_keys.list(status="active", limit=1000)` for a key audit**

`client.beta.organization.api_keys.list()` is the Admin API call in the Anthropic Python SDK (`anthropic>=1.1.0`, admin credential) that an audit iterates to see every active key in a Claude Console organization. Each key exposes `name`, `partial_key_hint`, `created_at`, `expires_at`, and `scope`. When `key.scope.type == "workspace"`, `key.scope.workspace_id` identifies the workspace. The Claude Cookbook example flags keys older than 90 days and keys with no expiry.

```python
from datetime import UTC, datetime

MAX_KEY_AGE_DAYS = 90
now = datetime.now(UTC)
flagged = []
for key in client.beta.organization.api_keys.list(status="active", limit=1000):
    age = (now - key.created_at).days
    if age > MAX_KEY_AGE_DAYS or key.expires_at is None:
        flagged.append(key)
```